**My AWS profile defaults to a different region than the one I pass as `-var "region=..."`. Will the Claude EFS bucket land in the wrong place?**

No. `customer-bucket-setup.tf`, the Terraform file for a customer-held Amazon S3 bucket under Claude Platform's Enterprise Frontier Safeguards (EFS), compares the AWS provider's region with the `region` variable. If they differ, it stops and changes nothing.

Set `AWS_REGION` and `region` to the same value. When re-applying, use the region you applied in before. On a first apply, use the region in the Claude Console's command. Without a Console command, use `us-east-1`, which Anthropic recommends:

```bash
AWS_REGION=us-east-1 terraform apply -var "bucket_name=<bucket name>" \
  -var "organization_id=<organization id>" -var "region=us-east-1"
```

If the bucket is for one customer of a company that offers Claude to its own customers, also pass `user_profile_id` on every apply.